**Getting rendered slides in front of the viewer**

An engineer adapting Anthropic's slide workflow for her team has the slide pictures on disk and asks how Claude is supposed to find and open them. The pptx skill, part of the anthropics/skills repository on GitHub, settles this with the last of its four image-conversion commands:

```bash
ls -1 "$PWD"/slide-*.jpg
```

This lists the rendered slide images, and the `"$PWD"` prefix means each entry is printed as an absolute path. The skill's instruction about the output is set in bold: "Pass the absolute paths printed above directly to the view tool." The view tool is what Claude uses to look at the images. Claude therefore takes the filenames from the listing as printed, which also reflects whatever zero-padding `pdftoppm` applied to the numbers for a deck of that length.